No instruction such as "cite your sources" has to be added to a prompt for Claude to attribute answers to supplied documents. On a supported model like `claude-opus-5-6` in the Messages API, the text blocks of the response that use the provided material come back with citations attached. What triggers this is the configuration `"citations": {"enabled": true}` on the `search_result` blocks holding that material.